**First result, late result, progress update: can someone untangle these?**

*I keep meeting these phrases around async tools on the Claude Messages API, and honestly they blur together for me. Are they three separate block types?*

All three are `tool_result` blocks. The first two names describe timing. The first result sits in the `user` message directly after Claude's tool call. A late result is any result for that same call sent afterward.

A progress update combines timing with status: it is a late result that is also a running result, meaning it has `status: "running"` and leaves the call open. If your application marks a test run as running right after the call, that block is the first result. A second running block sent later is a progress update.